Some Claude Cowork users work where an admin controls plugins, and a plugin they want may not be available to them yet. That situation doesn't block end-of-sprint prep. A written prompt asking Claude to read the closed cycle and the team channels, then produce a sprint retro and a separate on-call handoff, works with no plugin added. The Engineering plugin, home of `/tech-debt` and `/standup`, is a setup step that can be skipped.